**Textbook passage: error, downgrade, fallback and pause on Claude Platform**

A request that cannot proceed as written can end in four ways, and changes from summer 2026 illustrate each.

An *error* rejects the request. After Claude Opus 4.1 was retired on August 5, 2026, every Claude API request to `claude-opus-4-1-20250805` returned one. Anthropic recommended Claude Opus 5 as the upgrade, and researchers could ask for ongoing access through the External Researcher Access Program. A combination of settings can also cause an error. Claude Opus 5, launched on July 24, 2026, with thinking on by default, answered the following with a 400 error when effort was `xhigh` or `max`:

```json
{"thinking": {"type": "disabled"}}
```

That was a breaking change from Claude Opus 4.8. On Claude Opus 5, the setting is allowed only at effort `high` or below.

A *downgrade* serves the request on lesser terms. Claude Opus 4.6 treats `speed: "fast"`, the fast mode setting, this way and falls back to standard speed. Claude Opus 4.7 does not: once fast mode was removed for it on July 24, 2026, the setting returned an error, although standard speed still worked. Fast mode users had to migrate to Claude Opus 5 or Claude Opus 4.8.

A *fallback* brings in another model after a refusal. On July 24, 2026, server-side fallback, then in beta, gained a `"default"` mode for the `fallbacks` parameter, which applied Anthropic's recommended models by refusal category and required the `server-side-fallback-2026-07-01` beta header.

A *pause* halts work in a recoverable state. Since August 7, 2026, a Claude Managed Agents session that reaches its budget, a hard spending cap, stops starting model requests and reports `budget_reached`. Changing or removing the budget resumes it.